File views in the Claude API memory tool (Claude 4 and later models) come back from the application as a header plus numbered lines. In the customer service example, the `tool_result` content for `view` on a file starts this way:

```text
"Here's the content of /memories/customer_service_guidelines.xml with line numbers:\n     1\t<guidelines>\n     2\t<addressing_customers>\n..."
```

The header names the file's path. Every file line then begins with a line number padded by spaces, followed by a tab and the line's text.